**Where the AWS region goes when reading workspace rate limits**

To fetch a workspace's rate limits on Claude Platform on AWS, put the region in the hostname rather than in the path. The host takes the form `aws-external-anthropic.$AWS_REGION.api.aws`, and the usual organization path follows it with the workspace ID filled in:

```
https://aws-external-anthropic.$AWS_REGION.api.aws/v1/organizations/workspaces/$WORKSPACE_ID/rate_limits
```

A GET request to this URL calls the Claude API's beta List Workspace Rate Limits endpoint. Pointing the request at a different region means changing the `$AWS_REGION` part of the host.